Kenji maintains an open-source library and wants a reviewer that takes notes while it reads code. He already has a client, a list of messages and a place to store notes, and he needs the call that ties them together.

The Claude Cookbook's Python notebook on memory and context management shows it, with `MODEL` defaulting to `claude-sonnet-4-6`. Its helper `run_conversation_loop()` calls Claude's API with the memory tool enabled, executes the memory operations and returns the final response. In the call, `client` is an `Anthropic()` SDK client and `memory` is a `MemoryToolHandler`, the client-side handler for the memory files.

```python
response = run_conversation_loop(
    client=client,
    model=MODEL,
    messages=messages,
    memory_handler=memory,
    system="You are a code reviewer.",
    max_tokens=2048,
    max_turns=5,
    verbose=True,
)
```

Kenji puts his code in a user message inside `messages` and keeps the one-line system prompt, `max_tokens=2048` and `max_turns=5` as his starting values.